A developer for a career-coaching service has confirmed that coaches have their cameras on, yet clients moved from the lobby into the main call still sometimes see nothing. He wants code that stops depending on lucky timing.

The Zoom plugin's troubleshooting guide for the Zoom Video SDK on the web gives a fix pattern for missing remote video after a waiting-room transfer. Bind event listeners once, and gate their logic by the current session mode, waiting or main. On joining the main session, do two things: an immediate render pass over `getAllUser()`, and a short retry or poll window for streams that become available late. Handle three events: `peer-video-state-change`, `user-added` and `user-updated`. The pattern targets listener races during the rejoin and attach attempts made before the stream is ready.